**Q: When someone uses a Claude agent in Notion, I assume they can see the Managed Agents session streaming in from Anthropic's side?**

A: They can't see that part. In Notion's External Agents feature, the session does stream from Claude Managed Agents into Notion's client, but Notion product manager Eric Liu said users "don't know any of that is happening." What they see is Claude acting in the workspace: writing files, writing Notion pages, updating things and commenting. Liu described it as Claude doing everything that teammates and other agents can do in Notion, with the streaming from Managed Agents happening out of the user's view.